**Provisioning the gateway on ECS Fargate declaratively**

An operator who prefers declared infrastructure to a shell script can still use the Claude apps gateway AWS example bundle, `examples/gateway/aws`, a sample that is not a supported production deployment. The declarative route covers what `setup.sh` does for ECS Fargate, but it isn't a single apply. The Amazon ECR repository comes first through a targeted apply, the image is then built and pushed, and only after that does the full apply run. The files for this route are in the bundle's `terraform/` directory.